**Verifying the sequence of tool calls in a Claude Code plugin eval**

Some plugin behaviors depend on sequence, for example invoking a skill before reading a particular file. A Claude Code plugin eval can check this by comparing the earliest matching call of one tool with the earliest matching call of another. If either tool never ran, the check fails. Each side is a bare tool name or a `{ tool, input_match }` pair, supplied as `before` and `after`. The grader type for this in `claude plugin eval` (Claude Code v2.1.269 or later) is `tool_order`.

```markdown
---
type: tool_order
before: Skill
after: { tool: Read, input_match: "config" }
---
```